**What is FINNY in the Claude marketplace? I already have a FINNY account and saw the name listed there.**

FINNY is a connector listed in the Claude marketplace for people who already use FINNY. Its listing describes it as "Your FINNY campaigns, website visitor tracking, and prospect uploads in Claude." After adding it, a FINNY user works with their FINNY account by asking Claude in plain language. A request might be a question about recent campaigns, a check on how one campaign performed, an instruction to upload a list of prospects, or a search of the FINNY help center. The marketplace page offers it through an "Add to Claude" link.